**`CLAUDE.md` length in Claude Code**

`CLAUDE.md` is a file of project instructions that Claude Code loads into every session. Because it is always loaded, each of its lines takes a little of Claude's attention on every task, whether or not the line has anything to do with that task. The file works best when it is short and holds only what Claude couldn't work out from the code. Claude Code's memory guide recommends staying under 200 lines.